**Sorry if this is basic! In client-side fallback for the Claude API, how does the next message end up on the model that stepped in? I assumed sticky routing covered that everywhere.**

Sticky routing covers only server-side fallback. Client-side fallback has its own mechanism, called fallback state, and that is what keeps the later turns of a conversation on the model that answered the refused request.

Picture a request to Claude Fable 5 that gets declined and is then answered by `claude-opus-4-8` through client-side fallback. On the user's next message, the fallback state is the reason the conversation carries on with `claude-opus-4-8`. The two mechanisms serve one rule: once a fallback model has answered, the conversation stays with that model.